Nobody has touched the berth-assignment instructions in a marina operator's Claude assistant since launch, so the developer assumes they still work. Meanwhile, the harbor staff have changed how they book visiting boats, and the app has moved to a different Claude model.

Those instructions are an Agent Skill, and a deployed Skill needs monitoring even when its files stay the same, because drift or regressions can appear as workflows and models evolve. Monitoring has three parts. The developer tracks usage patterns, which takes application-level logging of the Skills included in requests, since the Skills API doesn't currently offer usage analytics. He collects feedback from the harbor staff who use the assistant. He also reruns the Skill's evaluations periodically, and a decline in scores is the signal to update the Skill.